**I've been scripting against the Plugins API for a while and assumed installation settings and shares cover different kinds of plugins. Is that how the split works?**

That's the split. In Anthropic's organization Plugins API, the three installation settings endpoints (list, set and remove) apply to organization-owned Plugins, and the shares endpoint applies to member-owned Plugins.

```
GET    /v1/organizations/plugins/{plugin_id}/installation_settings
POST   /v1/organizations/plugins/{plugin_id}/installation_settings/{target}
DELETE /v1/organizations/plugins/{plugin_id}/installation_settings/{target}
GET    /v1/organizations/plugins/{plugin_id}/shares
```

For a Plugin the organization owns, installation settings say which members it is for. For a Plugin a member owns, the shares list shows what its owner has granted. Check who owns the Plugin before choosing the endpoint.